**The LeanData MCP: An Overview**

The LeanData MCP is a plugin listed in the Claude marketplace. It connects Claude to LeanData Orchestration and Scheduling so that a user can run LeanData conversationally. Its listing summarizes the purpose in one line: "Connect Claude to LeanData to administer pools, manage meetings, and audit routing."

The listing also describes how responsibility is split between the two systems: "Claude does the reasoning, and LeanData enforces your rules and permissions throughout." A request is therefore worked out by Claude, while the organization's rules and permissions continue to be applied by LeanData.

Two groups of admin capabilities concern pools, whose members are the reps who receive work. The first group decides who gets work. An admin can add members to a pool or remove them, take a rep out of rotation, give a rep their turn back, and change a rep's share, count or place.

The second group concerns the pools themselves. Through Claude, an admin can create a pool, copy one or delete one. The admin can also edit a pool's settings, distribution, capping, membership rules and pool managers.

The distinction is one of scope. Changing a rep's share or restoring a turn affects an individual rep, whereas editing distribution or membership rules changes the configuration of a pool. The listing presents both kinds of change as things that admins can do.